An instructional coach has seen leveled worksheets drift apart when each one is written separately. Before recommending a tool to her middle school's English teachers, she asks what keeps a teacher plan and three student versions tied to the same content.

In Anthropic's k12-lesson-differentiation skill, from the anthropics/k12-teacher-skills repository, that job belongs to a file named `differentiation.json`. The skill has Claude write one complete copy of it as the common baseline for the whole set, meaning the plan plus the below, at and above grade-level documents. Every output path makes its documents from this file, whether the result is a Word document or an artifact. Its scope has a limit: it fixes what each document carries, not how a page looks. Shared content is written once, which is the skill's stated reason that tiers cannot drift.